A small platform team has a backlog of tool requests from its own agent and no time to write them. Outtake automated this work for the Recon Agent, its autonomous cyber investigator built on Claude.

Anthropic's July 2026 article gives an example of the loop. The Recon Agent finishes an investigation and reports that it could have done better with a tool it didn't have. A separate coding agent reads those suggestions, writes the new tool, and builds a test scenario to try it. A human steps in only at the very end, to judge whether the agent investigated better with that tool or not.

Engineering lead Jack Hayford gave the reason: “We are the bottleneck, and when you build these long, complex agents, it's very important that the feedback loop be automated.” He called it a lot faster and more satisfying for a developer.